A build engineer has a Zoom meeting listener with eight callbacks written, and her Windows build still refuses to create the object. The log says the pure virtual function "IMeetingServiceEvent::onAppSignalPanelUpdated" has no overrider. She wants to know why that one is demanded and how to declare it.

The Zoom plugin for Claude, partner-built and kept in anthropics/knowledge-work-plugins, covers it in its Windows build-errors guide. In the listing for `IMeetingServiceEvent` at Zoom Windows SDK v6.7.2.26830, eight methods are marked as required by all versions. One more, `onAppSignalPanelUpdated(IMeetingAppSignalHandler* pHandler)`, is required when `WIN32` is defined. The guide's example puts that override inside a preprocessor condition in the listener class:

```cpp
// Required when WIN32 is defined
#if defined(WIN32)
void onAppSignalPanelUpdated(IMeetingAppSignalHandler* pHandler) override;
#endif
```

Without an implementation under that condition, a pure virtual (`= 0`) method stays unimplemented, which the guide gives as the cause of error C2259.